**Searching for a conversion method on a beta Claude block in C#**

Resending a reply from `client.Beta.Messages.Create` requires turning response blocks into request blocks. Direct assignment does not work, because `BetaContentBlock` and `BetaContentBlockParam` are not assignment-compatible. Looking for `.ToParam()` also leads nowhere, as the Anthropic C# SDK does not define it. The conversion goes through JSON instead: each block's `Json` value becomes the constructor argument in `new BetaContentBlockParam(b.Json)`.

```csharp
var resend = resp.Content.Select(b => new BetaContentBlockParam(b.Json)).ToList();
```